**We're moving from hosted Claude Managed Agents to a self-hosted server. Do I have to rewrite my token rotation code?** I figured the GitHub requests were a hosted-only thing.

They aren't limited that way. The requests described in the Accessing GitHub guide for Claude Managed Agents work on your self-hosted server too, and that includes token rotation. Your client attaches a repository by adding a `github_repository` resource, with the HTTPS URL and an access token, when it creates the session. One self-hosted requirement to plan for: sessions can use only the Git hosts you allow, so the host must be listed under `git.allowed_hostnames` in your settings file.